# Q&A: getting skills and instructions into Claude Code self-hosted sessions

These answers apply to self-hosted environments, in public beta on Team and Enterprise plans, where a runner you deploy executes Claude Code cloud sessions.

**My session has three repositories. Do the skills from all of them load?**
Yes, unless the session is a thread in a project. The runner hands every repository to Claude Code as an additional directory, and each one's skills load.

**Does `CLAUDE.md` depend on which directory the session starts in?**
No. Each repository's `CLAUDE.md` loads wherever the session starts. PR Steward sessions are the exception, since they load no `CLAUDE.md` from the runner image or the checkout.

**Why does a project thread lack a skill that is committed to the repository?**
Project threads load no repository's skills or `.mcp.json`, and no repository's `.claude/settings.json` takes effect as project settings for them. The starting directory makes no difference. Add the skill to the runner image.

**Can Kubernetes deliver skills to a runner?**
On Linux with Claude Code v2.1.339 or later, mount a ConfigMap or Secret read-only at the runner's host config directory (`~/.claude` by default), or at or below a folder there such as `skills/`. Sessions can read the files, so credentials don't belong in the volume.

**We already mount a ConfigMap there, and a wrapper script copies from it. What changes at v2.1.339?**
Sessions begin using the volume's settings, rules, hooks and `env`, so review it before you update. Adjust the wrapper, or any hook doing the same job, so that it copies or links only files that are absent from the session's `CLAUDE_CONFIG_DIR`.